**ZDR customers and customers with neither program**

**Q:** A teammate says everyone who isn't on Enterprise Frontier Safeguards (EFS) can share one "non-EFS" workspace on Claude Platform. Is that right, even for accounts on zero data retention?

**A:** Your teammate is merging two groups that have separate routes. A customer who gets zero data retention (ZDR) instead of EFS has their requests sent through the workspace for ZDR traffic. A customer with neither EFS nor ZDR has their requests sent through the workspace without EFS. So "not on EFS" isn't enough to pick a route, and you also have to check whether the customer gets ZDR. Neither group belongs in the workspace with EFS on, where Anthropic can refuse requests for a customer it hasn't approved.